Setting and clearing follow different rules when you edit a Claude workspace's rate limits through the Rate Limits API. Clearing is broad: a settable limiter type such as `requests_per_minute` can be cleared on a `batch`, `model_group`, or `web_search` group alike. Setting depends on the group's type. For web search, the Set Workspace Rate Limits endpoint lets you assign a number to a single limiter type, `tool_uses_per_second`.